A recruiting platform is moving its company research feature from the Claude Messages API to Managed Agents. The developer is looking for where to switch on online lookups and where to copy the old cap on the number of searches.

In Managed Agents, web search is part of the agent toolset, and it is on by default once the toolset is added. No separate step enables it.

Only some settings carry over. Domain lists and `user_location` go on the toolset's `web_search` entry. Three options are not available in Managed Agents: `max_uses`, `citations` and `cache_control`.

For the migration, the developer adds the agent toolset, moves the domain lists and `user_location` to its `web_search` entry, and leaves `max_uses` out. If the feature depends on that cap, the Messages API supports it, with `max_uses` set on the `web_search` tool in the request's `tools`.